The error code `execution_time_exceeded` applies to a complete call of the Claude API code execution tool: the API returns it once that call passes the maximum execution time. It should not be confused with `detection_timeout`. That one is a status message, placed in the output of a normal result when one Python cell in programmatic tool calling (sandboxed code calling the request's other tools) exceeds its 90-second wall-clock limit.